Planning, running and delivering the work of every team, with AI and agents said to drive business results, is the purpose stated for one product in the Claude Marketplace. That product is monday. Its entry in the marketplace places it in the category "AI Workspace" and marks it "Powered by Claude".